A support engineer named Tomas is asked whether a command actually ran on a colleague's laptop during a remote session. He counts three control events for the same call in the transcript and assumes it ran three times.

The Compliance API's remote session messages endpoint (`GET /v1/compliance/apps/sessions/remote/{claude_remote_session_id}/messages`) labels each `type: "control"` block with a `subtype`:

- `permission_request`: a request for permission to call a tool.
- `permission_response`: an answer to such a request.
- `remote_tool_call`: the server sent the user's computer a request to make a tool call, to decline it, or to say what became of it.
- `remote_tool_result`: the server refused such a request.

One call can have several `remote_tool_call` and `remote_tool_result` events, so Tomas's count is not a count of executions. None of those events shows whether the computer ran the call at all.